**Briefing: explaining a network denial in Anthropic Sandbox Runtime (srt)**

**The block.** `network.deniedDomains` is an array that srt checks ahead of `network.allowedDomains` and that takes precedence over it. Entries may carry a `:port` suffix, and a bare `*` (or `*:22`) works as deny-all.

**The explanation.** The optional map `network.deniedDomainReasons` pairs a `deniedDomains` entry, matched by exact string, with a model-facing reason. A good reason names what is blocked and the sanctioned alternative. Entries lacking a reason report a generic one.

```json
{
  "network": {
    "allowedDomains": ["github.com"],
    "deniedDomains": ["github.com:22"],
    "deniedDomainReasons": {
      "github.com:22": "SSH pushes to GitHub are blocked; use an https:// remote"
    }
  }
}
```

**Where the reason appears.**

- It is shown in the `<sandbox_violations>` line when the entry denies a connection.
- For port 22, it is also delivered in-band. An SSH client tunneled through a no-auth SOCKS ProxyCommand, such as BSD `nc -X 5`, receives an SSH disconnect before key exchange with the reason as its description, and OpenSSH prints that verbatim.
- A client that authenticates to the proxy, as srt's injected `GIT_SSH_COMMAND` does, gets it on any port as the status phrase of the `403` answering its CONNECT. That command, and many an HTTP client, prints this phrase.

**Writing constraints.** For the SSH disconnect, stay below roughly 400 ASCII characters and lead with the imperative, because OpenSSH truncates and escapes non-ASCII. In the status phrase, the text is cleaned and cut the way the violation line is, and each non-ASCII character turns into `?`, since clients disagree about reading such characters in a status line.